**`retrieve`, `update`, `ack` and `stop` on `client.beta.environments.work`** are beta methods of the Anthropic TypeScript SDK that each return `BetaSelfHostedWork`. `retrieve` sends GET /v1/environments/{environment_id}/work/{work_id}, and `update` sends POST to that same path. `ack` posts to /v1/environments/{environment_id}/work/{work_id}/ack, and `stop` posts to /v1/environments/{environment_id}/work/{work_id}/stop. The positional argument is the work ID, not the environment ID.

```ts
client.beta.environments.work.retrieve(workID, { ...params })
client.beta.environments.work.update(workID, { ...params })
client.beta.environments.work.ack(workID, { ...params })
client.beta.environments.work.stop(workID, { ...params })
```